Priya administers her company's Slack workspace and notices that the dedicated Claude Code agent for a support channel is no longer assigned there. She wants to find out when the assignment ended and who ended it.

The Compliance API activity feed, `GET /v1/compliance/activities`, records this event as `ccr_agent_slack_binding_deleted`: a Claude Code agent's assignment to a Slack channel or workspace was removed. Priya filters by that type:

```
GET /v1/compliance/activities?activity_types[]=ccr_agent_slack_binding_deleted
```

Each record gives `agent_id` (such as "cagt_01HX..."), `slack_team_id` for the workspace (such as "T01ABC...") and `slack_channel_id` (such as "C01ABC..."), along with the `actor` and an optional `created_at`. An empty `slack_channel_id` is not missing data. It means the removed assignment covered the entire workspace rather than one channel. She keeps paging until `has_more` is `false`.